**Runbook: replacing a shared environment and retiring the old one**

This runbook uses the Python SDK for Claude Managed Agents (beta). It assumes a cloud environment, the sandbox configuration that sessions reference, whose networking should be tightened. `client` is the SDK client and `old_id` holds the old environment's ID.

**1. Record the current state.** Environments are not versioned, so a team that changes them often should keep its own log to match sessions to configurations.

```python
environments = client.beta.environments.list()
old = client.beta.environments.retrieve(old_id)
```

**2. Create the replacement.** An explicit host list under `limited` networking reduces the risks that come with `unrestricted`. This one admits `api.example.com`, plus the package manager hosts (public package registries and code hosts) for an agent that installs packages.

```python
environment = client.beta.environments.create(
    name="orders-limited",
    config={
        "type": "cloud",
        "networking": {
            "type": "limited",
            "allowed_hosts": ["api.example.com"],
            "allow_package_managers": True,
        },
    },
)
```

**3. Start new sessions with `environment.id`.** Each session gets a separate sandbox instance and sessions never share filesystem state, so new sessions do not inherit files from earlier ones. Note the switch in the log.

**4. Retire the old environment.** It persists until it is archived or deleted. Archiving leaves it read-only and allows no new sessions; deleting is a separate call.

```python
client.beta.environments.archive(old_id)
# or
client.beta.environments.delete(old_id)
```